**I'm new to this. When the shopping agent in anthropics/commerce-agents plans something like a trip, does it find good products first and then arrange them into a plan?**

The order is the reverse. The agent's `planning-goals` skill tells Claude to "Settle the steps first, then attach the items to them." The aim is a plan that the customer can take in at a glance, change one piece of, and act on when they choose. The skill's instructions come in four parts. Frame it deals with the facts and steps that shape the plan, Fill it deals with searching and attaching items, Show it deals with presenting the plan, and Change it deals with edits and adding items to the cart.